The fast decision tree in the Zoom plugin's Contact Center Android runbook maps failure symptoms to likely causes. Its first entry covers a Zoom Contact Center UI that does not open. The runbook points to an invalid `entryId` or `apiKey`, or to a missing init/listener sequence. `entryId` is the credential for chat, video and ZVA entry points, and `apiKey` is the credential for scheduled callback and campaign/tag use cases.